# Questions and answers: member limits and spending in the Claude API

**Which Claude API endpoint shows how much each organization member has spent so far?**
List Effective Spend Limits does. For each member of the organization it lists period-to-date spend, meaning the spending accumulated in the period up to now, along with that member's effective spend limit.

**What method and path does it use?**
The method is GET, and the path is `/v1/organizations/spend_limits/effective`. Written as a request line:

```
GET /v1/organizations/spend_limits/effective
```

**How is the path spelled?**
After `/v1` come three segments. The first is `organizations`, in the plural. Next is `spend_limits`, also plural and joined by an underscore. The last is `effective`.

**Does the address of the documentation match the API path?**
The two differ in one word. The reference page, titled "Effective", is at `https://platform.claude.com/docs/en/api/organization/spend_limits/effective`, where `organization` is singular, while the request path uses `organizations`.

**Is the listing by member?**
Yes. Anthropic's description of the operation reads, "List each member's effective spend limit and period-to-date spend," so both the limit and the spend are given for each member.